Five types and four statuses classify an item in the professor's review queue of Anthropic's Claude for Law School Clinics plugin. The `type` is intake, draft, memo, status or client-letter, and the `status` is pending, approved, edited-approved or returned. An item also carries `id`, `client`, `student`, a `submitted` timestamp, `content_path` and `flags`. Every flag pairs a rule with a detail:

```yaml
  flags:
    - rule: "Court filing"
      detail: "Eviction answer — always queued"
```

The `supervisor-review-queue` skill keeps these entries in `references/review-queue.yaml`.